A Java developer at a sailing-school scheduling company wants a wall display reading "longest wait so far" for agent jobs. He also needs to know what to print on a calm afternoon with nothing in line.

Self-hosted Claude Managed Agents (beta) supplies the starting point in its queue statistics, which Java reads through `client.beta().environments().work().stats()`. The field `oldest_queued_at` is spelled `oldestQueuedAt` in Java and PHP and `OldestQueuedAt` in C# and Go. It holds the timestamp of the oldest item still in the queue, whether that item is waiting to be claimed or has been claimed by a worker without acknowledgment. The gap between that time and now is the wait.

When no such item exists, Java returns `Optional.empty()`, his cue to print "no wait." The equivalent is `null` in JSON, `None` in Python and Rust, `nil` in Ruby and `""` in Go.